**Use Remote Control from your phone and other devices (Claude Desktop setting)**

**Use Remote Control from your phone and other devices** is a dropdown in the Claude Desktop app, found under **Settings > Code** or **Settings > Claude Code**. It sets which sessions in the Code tab connect to Remote Control, the feature that shows a local or SSH session on your other devices, and whether other devices can start a session. You may see a **Connect new sessions to Remote Control** switch in place of the dropdown. Turn that switch on or off to set whether new sessions connect.